# Pairing session: a Python client that stopped reading too early

Ines and Tobias were building a data-cleaning job on a self-hosted Claude Managed Agents server with the Python SDK.

**Tobias:** I took the first example from the hosted Session event stream guide. It reached our server untouched, since the terminal has `ANTHROPIC_BASE_URL` and `ANTHROPIC_API_KEY` set. But it quit halfway through a turn.

**Ines:** That example closes the stream at any pause. A session that pauses for a tool call sends `session.status_idle` with `stop_reason.type` equal to `requires_action`, and the turn isn't over then. Start from a loop like this, where `session_id` holds the session's ID:

```python
from anthropic import Anthropic

client = Anthropic()

with client.beta.sessions.events.stream(session_id) as stream:
    client.beta.sessions.events.send(
        session_id,
        events=[
            {
                "type": "user.message",
                "content": [
                    {"type": "text", "text": "Remove duplicate rows from the CSV in the working directory."}
                ],
            },
        ],
    )
    for event in stream:
        match event.type:
            case "agent.message":
                for block in event.content:
                    if block.type == "text":
                        print(block.text, end="")
            case "session.error":
                print(event.error.message if event.error else "unknown")
            case "session.status_idle":
                if event.stop_reason.type != "requires_action":
                    break
            case "session.status_terminated":
                break
```

**Tobias:** I meant to send `user.define_outcome`, so a grader would check the work against a rubric.

**Ines:** Outcomes don't exist on a self-hosted server, and that event comes back with a `400` error. Describe the task in `user.message`, as above.

**Tobias:** How does the CSV get in, and the cleaned copy out?

**Ines:** Through the sandbox's working directory or the Files API.

**Tobias:** Should I drop the hosted guides?

**Ines:** Keep them for the core concepts and the feature examples. Some features need a server setting first or an edited example, and cURL samples need `$ANTHROPIC_BASE_URL` in place of `https://api.anthropic.com`.